`py_side.py` and `node_side.mjs` together make up the parity harness of run1-toml, the first dogfood run of Anthropic's Claude Code Migration Kit, which migrated toml 0.10.2. Two settings point the harness at a local clone:

```
TOML_SRC      # Python source checkout
TOML_TS_DIST  # built TypeScript dist
```

`TOML_SRC` takes the location of the Python source checkout, while `TOML_TS_DIST` takes the location of the built TypeScript dist. The harness belongs to a set of preserved run artifacts, which are not runnable demos.